The equity research plugin is one of the add-ons in Anthropic's financial services plugins for Claude. It writes earnings updates and initiating coverage reports, tracks catalysts, and screens for new ideas. It builds on the financial analysis core plugin, which provides the shared tools and data connectors used across the set, so add the core plugin first and equity research afterward.